How many tokens did the projects tagged `CC-4410` use in November? A cost report's rows carry `cost`, so that question goes elsewhere in the Usage and Cost Analytics API. Keep the parameters of the cost request by project or project tag (beta, Claude Enterprise only), stay within a 31-day range, and send them to the usage endpoint. Code that read `cost` from each row has to read `usage` from these rows.